**Closing time for two hundred cafés**

A point-of-sale product writes an end-of-day summary for each café using the Claude API. Most cafés close their tills within the same ten minutes, and each till triggers a call immediately. On evenings when HTTP 529 errors appear, dozens of summaries are lost at once.

A 529 (`overloaded_error`) signals high API demand or service capacity being reached, and it is retryable. Retrying with exponential backoff, waiting longer after each failure, is the base fix. Two design changes can be added to it: spreading requests over time and implementing request queuing.

Both suit this product, since owners read the summaries the next morning. A till can add its job to a queue instead of calling the API directly. A worker then releases jobs steadily through the night and returns any job that gets a 529 to the queue.